**Q: What does a successful response look like when I retrieve a Claude Tag Bundle? I'm writing a parser.**

The Claude API's beta Get Bundle endpoint returns a `BetaClaudeTagBundle` object, which describes a named set of access that Claude can use in Slack. An example 200 response, with placeholder values:

```json
{
  "id": "id",
  "created_at": "2019-12-27T18:11:19.117Z",
  "description": "description",
  "display_name": "display_name",
  "instructions": "instructions",
  "type": "bundle",
  "updated_at": "2019-12-27T18:11:19.117Z"
}
```

Seven fields appear in that example. `type` has the value `"bundle"`, and `created_at` and `updated_at` are timestamps. Your parser shouldn't expect Plugins, repositories, credentials, or domains here, because Get Bundle doesn't return what the Bundle grants.